Content-matching ask rules, such as `Bash(git push *)`, fall back to a permission prompt in Claude Code's auto mode, where a classifier model reviews actions for you. Recursive deletes are a special case. In the main conversation of an interactive session, the classifier can block `rm -rf` or another recursive delete before the ask rule's prompt appears. To run a delete you intended, first allow it from the prompt that says auto mode blocked it. When Claude retries the delete, approve it again at the ask rule's prompt.